A quoting coordinator at a contract manufacturer opens a spreadsheet from a buyer. It lists three parts, each wanted on a different date. One part's quantity is written as a range, and another asks for pricing at several order sizes. He is tempted to take a midpoint quantity and log three separate jobs.

The Claude for Manufacturing plugin's `customer-inquiry-intake` skill, which extracts a request for quote (RFQ) into one intake form, has Claude do neither. When a quantity arrives as a range or with price breaks, Claude is to capture that structure and never average it. When an RFQ holds multiple parts with different dates, Claude is to record one inquiry with multiple line items and per-line dates.

The coordinator's intake form therefore has three lines, each carrying its own delivery date and its quantities with their breaks.